A support macro at a film-production scheduling company tells every client to copy the profile ID onto their key exactly as written. Some studios run on Azure and others on Google Cloud.

The macro suits only the Azure studios. For a customer-held key under Enterprise Frontier Safeguards (EFS), a beta feature of Claude Platform, both clouds need `anthropic-efs-user-profile` on the key, added alongside the organization label or tag from Anthropic's guide. The letter case differs. For the user profile ID `uprof_011CZkZCu8hGbp5mYRQgUmz9`:

| Cloud | Kind | Value |
| --- | --- | --- |
| Google Cloud KMS | label | `uprof_011czkzcu8hgbp5myrqgumz9` |
| Azure Key Vault | tag | `uprof_011CZkZCu8hGbp5mYRQgUmz9` |

Google Cloud KMS takes the ID in lowercase, and Azure Key Vault keeps the capitals.